An inventory assistant for a warehouse runs Claude Sonnet 5.5 without up-front thinking. Its developer wants pickers to see the model's comments between stock lookups, so he copies a display setting from another project into the thinking configuration. Every request now fails with a 400 error.

The setting for no up-front thinking on Claude Sonnet 5.5 is `between_tools`, and it accepts no `thinking` field other than `type`. Adding `display` is what causes the error. The configuration should be exactly this:

```json
"thinking": {"type": "between_tools"}
```

Nothing is lost by removing `display`. Notes the model writes between tool calls that exceed a sentence or two come back as progress-update `thinking` blocks, and under `between_tools` those blocks already contain their summaries. His client only has to render each `thinking` block that has text. The Claude API accepts `between_tools` at `high` effort or below.